**So I keep seeing `structured_content` next to `content` on tool results in my Rust client. Is it for the model, or can my own code do something with it?**

Your own code can use it. On a Model Context Protocol (MCP) tool result, `structured_content` is data that the client application can work with directly. The Rust client in the "Build an MCP client" tutorial (docs version 2026-07-28) shows a small example: when the value is a JSON array, it adds the item count to the output that the user sees.

```rust
if let Some(Value::Array(items)) = &tool_result.structured_content {
    final_text.push(format!("[{name} returned {} items]", items.len()));
}
```

`final_text` collects the lines of the answer, and `name` is the tool's name. Claude receives the result's text blocks, and gets the serialized `structured_content` only when there is no text to send.